# How to make an MCP extension official

These steps follow SEP-2133, the Final-status Model Context Protocol proposal on extensions (created 2025-01-21). It records the design as accepted, so check the current specification for later changes. An extension is an optional addition to MCP beyond the core protocol, and a SEP is a proposal that goes through MCP's review process.

1. **Decide whether to incubate.** You MAY start as an experimental extension to prototype and collaborate first. Incubation is encouraged but not required, and an experimental extension still graduates through the standard SEP process described here.
2. **Take the idea to a working group.** The proposal SHOULD be discussed and iterated on in a relevant working group before you submit it.
3. **Build a reference implementation.** At least one, in an official SDK, MUST exist before review. It shows that the extension is practical and implementable.
4. **Write the SEP.** File it in the main MCP repository under the standard SEP guidelines, with the type **Extensions Track**. Review and acceptance work as they do for Standards Track SEPs; the type signals an extension rather than a core protocol addition. The SEP must name the Working Group and the Extension Maintainers who will be responsible. If you incubated, it MAY cite the experimental repository and the implementations built there as evidence of practicality.
5. **Go through review.** The Core Maintainers review the SEP and have final authority over whether it becomes an Official Extension.
6. **Open the follow-up PR.** After approval, the author SHOULD produce a PR that introduces the extension to the extension repository and references it in the main spec. Additional clients, servers and SDKs MAY then implement it.